**I lost track of a credential ID, and a colleague added some in claude.ai too. Can I see everything a Claude Tag Bundle holds from Python?**

Yes. The `list` method of the Claude Tag API (beta, Claude Enterprise organizations only) returns a Bundle's credentials for outside services, including those that people added outside the API, such as in claude.ai. It serves both for audits and for finding an ID. Pass the Bundle's `capp_` ID:

```python
import anthropic

client = anthropic.Anthropic()

credentials = client.beta.organization.claude_tag.bundles.credentials.list(
    "capp_011CZkZjLP1cWxj5EtMmdgbq"
)

for credential in credentials:
    print(credential.id, credential.display_name)
```

Results are paginated with the newest credential first, and the Python loop fetches further pages automatically as it needs them.